Kwame, a product manager at a gaming studio, tends to send vague data requests and get back the wrong table. He wants to know what details matter. The first step of the `/write-query` skill, in Anthropic's Data Analyst plugin, tells Claude to parse the user's description for six things: output columns (the fields in the result), filters (time ranges, segments, statuses), aggregations (GROUP BY operations, counts, sums, averages), joins (whether several tables must be combined), ordering, and limits (a top-N or sample requirement). One of the skill's own examples covers several of them:

```
/write-query We have a 500M row events table partitioned by date. Find the top 100 users by event count in the last 7 days with their most recent event type.
```

That request gives a time filter, a count and a top-100 limit.